`metadata.version`, `metadata.product`, `metadata.logged_time` and `metadata.profiles` have no counterpart field on an Anthropic Compliance API Security posture activity, so your pipeline supplies them when it builds the Open Cybersecurity Schema Framework (OCSF) event. The version is `1.6.0`, the vendor name is `Anthropic`, the product name is `Compliance API`, and the profiles include `host`. `metadata.logged_time` is the time you stored the activity (`stored_at`), in milliseconds since the Unix epoch. With a sample time:

```json
"metadata": {
  "version": "1.6.0",
  "profiles": ["host"],
  "logged_time": 1794495910000,
  "product": { "vendor_name": "Anthropic", "name": "Compliance API" }
}
```